All pods in the release's namespace are allowed by a default rule while the egress policy of the Claude Enterprise MCP tunnel Helm chart is on and its server list is empty. That rule ends with the first entry. So when `DNS lookup failed` or `upstream connection failed` in the proxy's log leads you to add one MCP server to an empty list, add the rest of your servers too. The list is the top-level value `networkPolicy.egress.mcpServers`.